`suppress_notification` is accepted by both `.approve(...)` and `.deny(...)` on `client.beta.organization.spend_limits.increase_requests` in the Python SDK. These Spend Limits API methods resolve a Claude Enterprise member's request for a higher spend limit, and Anthropic emails the member about the outcome by default. Setting `suppress_notification=True` withholds that email, which suits an organization whose own system informs the member. Both methods need an Enterprise Admin API key with `write:spend_limits`.

```python
import anthropic

client = anthropic.Anthropic()

client.beta.organization.spend_limits.increase_requests.deny(
    "slir_01AbCdEfGhIjKlMnOpQrSt", suppress_notification=True
)
```